To show the state of a nonconformance report by color, Claude for Manufacturing reuses semantic colors it already has. A closed item gets `--good`. An item waiting for approval, or one that is blocked, gets `--warn`. When an escape clock is running or the item is overdue, the color is `--critical`. The plugin applies this three-way mapping to the status pills, the small colored status labels on its Quality Register dashboard.